While reading a plugin's page in Claude, a video editor named Kwame notices that one entry carries the label **Runs in each session**, and he wonders how it differs from the others. He had assumed every connection in the package simply talked to a website.

That entry is a local connector. A plugin packages skills, MCP connectors, commands and agents, and its ordinary connectors reach outside services with the account the user connects. A local connector instead runs a program on a machine, such as Kwame's computer or one in the cloud, rather than reaching a service over the internet. It is one of the plugin parts that run code.

Kwame can spot one in two ways: the plugin's page either marks it **Runs in each session** or lists it apart from the plugin's other connectors.